Download Plugin Version Archive is a method of Anthropic's Plugins API, which is open to Claude Enterprise organizations only (not Claude Console organizations, nor those with HIPAA readiness enabled). It is called with an HTTP GET on this path:

```
GET /v1/organizations/plugins/{plugin_id}/versions/{version}/content
```

The request names one Plugin and one of its versions, and the API answers with that version's `.zip` archive. Nothing is changed on the way out: the archive arrives exactly as it is stored.